**Q: I'm in `bypassPermissions` mode with an allow rule for this connector tool, yet Claude Code keeps saying "Your organization requires approval for this tool". How do I make it stop?**

Neither your mode nor your rule will skip it. That message means your organization set this claude.ai connector tool to `ask`, and Claude Code then prompts on every call Claude makes, giving the reason `Your organization requires approval for this tool`. The prompt shows up even in the `acceptEdits`, `auto` and `bypassPermissions` permission modes, matching allow rules don't suppress it, and the terminal gives you no way to save your answer.

This applies outside the Claude desktop app's local and SSH sessions, where `ask` doesn't reach Claude Code and normal permission rules apply.